**Log entries that commit to different sets of fields**

Entries in one Access Transparency transparency log (beta) may not all commit to the same fields. Verification copes without any bookkeeping from you, since the verifier reconstructs the applicable entries for each event and passes it when the inclusion proof fits one of them. Your part is running a release of Anthropic's `axt-verify` that can rebuild the latest form your log writes. The field set is identified by each entry's first byte, called the leaf version.